**Q: I normally put scopes on every Atlassian token I make. Can I use a scoped token, or a service account token, with the Jira & Confluence option in Claude Tag?**

No. The API token for Claude Tag's **Jira & Confluence** entry must be created without scopes.

The limit comes from Atlassian. It accepts tokens with scopes, including service account tokens, only at its `api.atlassian.com` gateway and not at your site's own hostname. The **Jira & Confluence** entry sends the token to your site's hostname, such as `your-domain.atlassian.net`, so it can't use them.

If your organization requires tokens with scopes, skip that entry and connect through the Atlassian gateway instead, using a custom connector for `api.atlassian.com` inside a new Claude Tag bundle.